# Release checklist: a computer use agent with an advisor and fallbacks on Claude Opus 5.6

An agent can carry tool versions and model names besides its main model ID. When the main model becomes Claude Opus 5.6 (`claude-opus-5-6`), each of these needs review, because a Messages API request that breaks the following rules can return a 400 error.

**Computer use**
- [ ] The request declares the `computer_toolset_20260801` toolset.
- [ ] No earlier computer use tool version is declared in its place.
- [ ] If the agent previously ran on Claude Opus 5, 4.8, 4.7, 4.6, 4.5, 4.1 or Claude Sonnet 5, the agent loop has been revised. For these migrations the toolset changes the loop, so updating the declaration is only part of the work.

**Advisor tool (beta)**
- [ ] The model named as advisor is a supported advisor.
- [ ] It is not a Sonnet model, a Haiku model or an Opus model older than Claude Opus 5. The API rejects all three groups.
- [ ] If the agent previously ran on Claude Opus 4.8, 4.7, 4.6 or Claude Sonnet 5, any code that reads the advice text has been updated. Each advisor supported with Claude Opus 5.6 returns its advice encrypted, so choosing a different supported advisor does not restore readable text.

**Fallback models (beta)**
- [ ] Every entry in the `fallbacks` list is a permitted fallback model for Claude Opus 5.6.
- [ ] C# and Go services have been searched under the spelling `Fallbacks`.

The advisor and the fallback list are checked separately, since one requires a supported advisor and the other requires permitted fallback models.